# The life of a resumption token

When a Claude Messages request enables Resumable Messages (beta, header `resumption-2026-10-08`), a response that stops early can return a resumption token, which a later request sends back to continue the turn. Four properties govern how an application can treat it.

**It may never be issued.** Compaction requests never receive one. The API also withholds the token when the request that would resume the turn couldn't fit within the context window or the request size limit. A short response might come back without one, and further conditions can have the same effect, so code can't assume that every stop is resumable.

**It expires.** The clock starts at the response that returned the token and runs for 24 hours. One kind is much shorter lived: an `available_on_other_model` token lasts 5 minutes.

**It belongs to its recipient.** On the Claude API, a token works only for the organization and workspace that received it. A worker that runs in a second workspace of the same organization can't resume the turn. The `available_on_other_model` kind adds one more binding, to the platform.

**It has no set length.** The token grows along with the incomplete block, meaning the block that Claude hadn't finished when the response stopped. For that reason it shouldn't go into a database column or a header that has a size limit. It also counts toward the request size limit, and on a cloud platform the limit that applies is that platform's own.

As an illustration, a job queue that retries a paused turn ten hours later from the same workspace is within the rules for an ordinary token. The same delay is far too long for an `available_on_other_model` token.